Where you add capacity for dynamic workflows (beta) depends on how your self-hosted Claude Managed Agents server is deployed. Servers whose script-launched agents frequently near 128 concurrent agents, the maximum under the default `scheduler.max_concurrent_turns`, should each have 4 vCPUs and 8 GiB of memory, with another 1 GiB for Files API use. Kubernetes takes this through `server.resources` in the server values file. Sizing the host itself is the method for Docker Compose.